**Changing an OpenTelemetry destination from AWS or Google Cloud**

An organization that uses Claude through Claude Platform on AWS or through Google Cloud (Anthropic managed) can modify a telemetry destination, the OTLP/HTTP endpoint that receives exported spans, on its own platform. The base URL and the credentials differ: AWS requests are SigV4-signed, Google Cloud requests carry a Google access token, and direct requests to `api.anthropic.com` carry an Anthropic API key. All three reach the same beta operation, Update a Telemetry Destination, whose method and path are `POST /v1/organizations/telemetry_destinations/{destination_id}`.